Felix staffs a university help desk and has two tickets to pass to Claude Support. One lecturer can't get past the login when linking an app to Claude. Another linked it fine, but one action errors out, and Felix is hunting for an error code that doesn't seem to exist.

The two Claude connector problems call for different details. For the authentication failure, he includes the newest `ofid_` reference from the error, the connector name, and the time and timezone. For the second case, where a connector is connected but one of its tools fails, there is no reference ID at all. Felix can stop searching and send Support the connector, the tool name, and the time it failed.